To track removed workspaces, a developer at a manufacturing firm on Claude Enterprise scans the project list for entries with `deleted_at` set. A user deleted two claude.ai projects yesterday, but only one shows up with a timestamp. The other has vanished.

The Compliance API treats the two project kinds differently. A classic project, which bundles chats, stays listed after a user deletes it, with `deleted_at` set. For a project in the new projects experience, where Claude coordinates work in one ongoing conversation, a user's delete makes the API stop returning the project and its files. Its sessions are deleted along with it.

Scanning `deleted_at` therefore catches only classic projects. For projects whose `is_coordinated` was `true`, the tracker can compare the current List projects results with IDs saved from earlier runs.